# Before you repair an MCP tunnel setup in Claude Enterprise

Two repair actions on a Claude Enterprise MCP tunnel are reserved for moments when a procedure step or a troubleshooting fix sends you to them: running the tunnel's setup component again and revoking a certificate authority (CA). An Owner, meaning someone with the Owner or Primary Owner role, opens the tunnel's page from **Organization settings > Tunnels** in claude.ai, at https://claude.ai/admin-settings/tunnels.

**Check whether the tunnel is a research preview.** Any one of three signs on the tunnel's page identifies a research preview tunnel: a **Beta** badge, a **Beta token**, or no **Connect tokens** section. The repair procedures cover such a tunnel only on release 3.0.0 or later. On an earlier release, follow the upgrade from research preview, or contact your Anthropic account team.

**Read the commands with the right defaults.** Unless a step says otherwise, these rules hold:

- Helm commands use `values.yaml` and the name `mcp-tunnel`.
- Docker Compose commands run in the install's deployment directory.
- An install with a different install name uses that name instead of `mcp-tunnel` in every step and command.
- Argo CD and `kubectl apply` installs, Kustomize included, follow the Helm instructions wherever their tool has none of its own.

**Confirm that a rerun can help.** Setup doesn't run when the install's certificate option is your own server certificate, and `kubectl apply` requires that option. A plain rerun is also the wrong procedure when setup needs a token, for example to add its CA to the tunnel, and has no valid one. In that case, run setup with a new setup token, which an Owner creates for the tunnel under **Setup tokens**.